Fatima, a data engineer, has closed off `/data/warehouse` so that her agent's sandboxed commands can't read it. Now the agent needs one subfolder, `/data/warehouse/schemas`, to write queries. She considered listing every sibling folder one by one and leaving only that one out.

The TypeScript Agent SDK offers a shorter route. `SandboxFilesystemConfig`, the type of the `filesystem` setting in the `sandbox` option, has `allowRead`: file path patterns to re-open for reading inside a `denyRead` path. (`denyRead` is the list of patterns denied read access.) `allowRead` defaults to `[]`. When `denyRead` is set in the `sandbox` option, `allowRead` should be set in that same option, so Fatima writes both together:

```typescript
options: {
  sandbox: {
    enabled: true,
    filesystem: {
      denyRead: ["/data/warehouse"],
      allowRead: ["/data/warehouse/schemas"]
    }
  }
}
```

The broad denial stays in place, and the schemas folder is re-opened for reading.